**Q: For an ordinary Windows app using the Zoom Video SDK, letting the SDK draw video into my window is the recommended route, isn't it?**

It is. `IZoomVideoSDKCanvas` lets the Zoom Video SDK for Windows render video directly to your application's window handle (HWND), and the Windows API reference in the Zoom plugin of Anthropic's knowledge-work-plugins repository marks it "Recommended for most apps."

A participant's canvas comes from `GetVideoCanvas()` on their `IZoomVideoSDKUser`. Rendering starts with `subscribeWithView(hwnd, aspect, resolution)` and stops with `unSubscribeWithView(hwnd)`. To change the aspect ratio, call `setAspectMode(aspect)`, and to change the resolution, call `setResolution(resolution)`. All four methods return `ZoomVideoSDKErrors`.

```cpp
IZoomVideoSDKCanvas* canvas = user->GetVideoCanvas();
canvas->subscribeWithView(hwnd, aspect, resolution);
canvas->unSubscribeWithView(hwnd);
```